A concert-finder app uses prompt caching on the Claude API and lets the model search the web for tour dates. After each search, `usage` reports tokens written to cache that don't match any breakpoint in the code, and the developer files it as a bug.

The write is expected. When a request already uses caching, server tools such as web search automatically insert a 5-minute cache write after the tool results, at a position the developer never marked with `cache_control`. It is not an invalidator and says nothing bad about the prompt prefix.

To account for such writes, look at `usage.cache_creation`, which breaks the `cache_creation_input_tokens` total down by TTL (cache lifetime). `ephemeral_5m_input_tokens` holds the 5-minute portion and `ephemeral_1h_input_tokens` holds the 1-hour portion.